The matching rules for Anthropic's zero data retention (ZDR) eligibility list tell a company on Claude Platform which details of its customers to compare. Use each customer's primary domain, and ignore personal email domains such as `gmail.com`. Check every legal entity separately, which includes subsidiaries and government agencies. When a parent matches the list, that match doesn't extend to related entities unless Anthropic confirms it in writing.